**Pairing Session Notes: A First Streamed Call in C#**

Priya, new to the Claude API C# SDK, had an empty file and an existing `client`. Tomás suggested starting with the imports used alongside `MessageContentAggregator`, followed by the request definition.

```csharp
using Anthropic;
using Anthropic.Helpers;
using Anthropic.Models.Messages;

var parameters = new MessageCreateParams
{
    Model = "claude-opus-5-6",
    MaxTokens = 64000,
    Messages = [new UserMessageParam { Content = "Write a haiku" }]
};
```

"That object goes into `client.Messages.CreateStreaming`," he said. "What comes next depends on whether you care about the events or only the finished haiku."

Priya wanted only the result at first, so she wrote a single statement that waits for the final `Message`:

```csharp
Message message = await client.Messages.CreateStreaming(parameters).Aggregate();
```

She then asked what the events look like when a program does read them. Tomás explained that each item is a `RawMessageStreamEvent`, read with `await foreach`, and that six TryPick methods identify its kind. Three have short names: `TryPickStart`, `TryPickDelta` and `TryPickStop`. The other three concern content blocks: `TryPickContentBlockStart`, `TryPickContentBlockDelta` and `TryPickContentBlockStop`.

Priya began typing a loop beneath her `.Aggregate()` line, and Tomás stopped her. Keeping both would send two requests, since each pass over a stream makes its own. She deleted the `.Aggregate()` statement and replaced it with one pass that exposes the events and still yields the message:

```csharp
var aggregator = new MessageContentAggregator();
await foreach (RawMessageStreamEvent streamEvent in client.Messages.CreateStreaming(parameters).CollectAsync(aggregator))
{
    // inspect streamEvent with a TryPick method
}
Message message = aggregator.Message();
```